**Q: Poller's up in the claude-quickstarts docker-memory demo. How do I start a session with the memory attached?**

Use any other terminal or machine that has the same `claude-lock.json`, the file where `ant apply` recorded the resource IDs. Read each ID with `jq`, keyed by the file that declares the resource. Then create the session with the store as a resource and a first `user.message` event:

```sh
agent=$(jq -r '.resources["./agents/memory-demo.md"].id' claude-lock.json)
environment=$(jq -r '.resources["./environments/self-hosted.yaml"].id' claude-lock.json)
store=$(jq -r '.resources["./memory_stores/user-preferences.yaml"].id' claude-lock.json)
ant beta:sessions create --agent "$agent" --environment-id "$environment" \
  --resource "{type: memory_store, memory_store_id: $store, access: read_write}" \
  --initial-event "{type: user.message, content: [{type: text, text: 'Remember that I indent with tabs, 3 wide.'}]}"
```

The `--resource` flag attaches the store with `read_write` access, and `--initial-event` supplies the opening message.